Claude Desktop on third-party (3P) routes inference through a provider the organization configures, and that choice sets how far the deployment is separated from Anthropic. With Google Cloud's Agent Platform or Amazon Bedrock, the cloud provider processes conversation data in the regions that the configuration allows. With Microsoft Foundry, Anthropic operates the Claude models, and data residency depends on the Foundry deployment type. With the Claude API, Claude Platform on AWS, or Claude Models on Google Cloud (Anthropic managed), conversations are sent to Anthropic.